Running `--init` in the integration-management skill, from the corporate-legal plugin in Anthropic's claude-for-legal repository, gives different output depending on what is provided. A full purchase agreement (PA) yields a complete workplan, Required Consents with deadlines, and PA dates. A PA plus a contract list yields the full tracker and the contract assignment tier list. A deal summary or to-do list yields a standard workplan skeleton with Required Consents as placeholders. With no input, the result is a standard scaffold in which the attorney fills in the consents and contract lists.